**Surfacing decisions and incident patterns unprompted**

During an incident, reports arrive in a channel, and a pattern across them can be spotted and flagged by Claude without anyone tagging it. Project channels gain in a different way: Claude looks up a past decision when someone asks about it and explains how it bears on other work, such as the mobile work, which speeds up the conversation. Both contributions come from untagged replies, the Claude Tag behavior in which Claude joins in without an @-mention.